**What goes over the API when I answer a tool approval prompt in the `ant` terminal view?**

*I know the Managed Agents event types from SDK work and want to map the CLI onto them. Is my typed explanation just another `user.message`?*

No, it travels with the confirmation. When `ant beta:sessions connect` shows **Allow tool call?** for a call that is waiting for approval, your answer makes the CLI send a `user.tool_confirmation` event. Picking the third option, **No, and tell the agent why**, lets you type a reason, and the CLI passes that text as `deny_message`. The other two options are a plain **Yes** and a plain **No**.

The prompt appears for calls under the `always_ask` permission policy, or under `auto` with no determination.